**Can `allowedPluginMarketplaces` be delivered without MDM in Claude Desktop?**

*I remember `allowedPluginMarketplaces` being MDM-only. We deliver Claude Desktop config through a bootstrap server, so are we locked out?*

That restriction was real but brief. Claude Desktop v1.17377.1 (2026-06-30) added `allowedPluginMarketplaces`, of type `object[]`, as an MDM-only key that bootstrap JSON could not set. It holds the plugin marketplace git URLs that an admin configures, and these appear under the Directory's Organization tab.

A week later, v1.19367.0 (2026-07-07) allowed the key to be delivered per-user through the bootstrap server, the server that supplies remote configuration. The key was marked beta in that release. Bootstrap delivery therefore needs v1.19367.0 or later, while v1.17377.1 required MDM (plist or registry) deployment.